**I'm new to this. With the MLflow Skills plugin installed, do I have to learn which skill does what and call it by name, or can I just describe what I want?**

You can just describe what you want. The MLflow Skills plugin for Claude Code has 11 specialized skills, and it includes a dispatcher skill, whose job is to automatically route each MLflow request to the right specialist skill. In practice you ask Claude to work with MLflow in natural language, and the plugin picks the appropriate skill. A plain request such as "set up MLflow for my project" is enough to begin.